**Our team has built agents before, and we'd prefer not to design every finance workflow from nothing. Has Anthropic prepared any starting points?**

Anthropic's deployment guide for financial services presents 10 pre-built finance agent templates. The May 5, 2026 article announcing the guide, "Deploying Claude across financial services," names five kinds among them: pitch builders, market researchers, KYC screeners, general ledger reconcilers, and month-end closers. Those five are examples drawn from the set of 10 and not the complete list. The same article describes the guide as covering the pre-built finance agent reference architectures that Anthropic has shipped.